**Testing a policy what-if without paying for model calls**

Asking what a changed ruleset would decide about content you have already processed costs nothing when verdicts come from a model-free engine and the extracted fields are on hand. A fresh Claude call is needed only when the new rules depend on a derived field that wasn't extracted before. For example, adding a rule built on `signup_bonus_over_1000` required extracting the synthetic ad again before evaluating it. This free re-evaluation of existing extractions is a property of the pipeline in the Claude Cookbook guide "Content policy enforcement with Claude".